**Q: Total beginner here. Once I have the AWS Transform plugin, what do I actually type to get a migration going?**

You ask Claude to perform a migration or analysis task. The AWS Transform listing in the Claude plugin marketplace gives these example prompts for migrations and upgrades:

- "migrate .NET Framework to .NET 8" starts a guided .NET modernization.
- "convert SQL Server to Aurora" plans and executes a database migration.
- "modernize my mainframe COBOL" transforms COBOL to Java.
- "move VMware to EC2" migrates virtual machines to AWS.
- "upgrade Java to version 21" upgrades language and SDK versions.

Pick the one that matches the system you want to move or upgrade.